A museum volunteer who knows some Python wants a script that drafts wall captions for an exhibit. She has a Claude Console account and has already signed in with `ant auth login`, but she has never sent Claude a request from code.

The Anthropic Python SDK fits, and `pip install anthropic` installs it. She saves this as `quickstart.py`:

```python
import anthropic

client = anthropic.Anthropic()

message = client.messages.create(
    model="claude-opus-5-6",
    max_tokens=1000,
    messages=[
        {
            "role": "user",
            "content": "Draft a caption for a display of Roman oil lamps.",
        }
    ],
)

for block in message.content:
    if block.type == "text":
        print(block.text)
```

The `client.messages.create` method sends a request to the Claude Messages API. It names the model, sets `max_tokens` to 1000, and passes a list with one dictionary containing a `role` and the `content`. Typing `python quickstart.py` runs the script and prints the reply.